**Use `org:admin` for members, external keys and OpenTelemetry destinations**

A credential with the `org:admin` scope is what an Anthropic Terraform provider block should have on the Claude API to change workspace members, external keys or OpenTelemetry destinations. Use it in place of a personal or service account key scoped to the organization. For `anthropic_telemetry_destination`, the wrong choice has a delayed effect: if an apply replaces the destination's credentials and the API refuses the key, the destination keeps its old credentials. Its exports stop once your observability platform revokes them.